**"Plugins and skills", formerly "Skills"**

"Plugins and skills" is the current name of a Claude Enterprise switch that was previously called "Skills". Because it is the same switch under a new name, an organization that turned Skills off earlier is covered by the block in effect since November 30, 2026, under which synced plugins are blocked in Cowork and in the Code tab in Claude Desktop while the switch is off.